`max_jwt_lifetime_seconds` is a read-only Number attribute of the `anthropic_federation_issuer` data source in the Anthropic Terraform provider. It gives the maximum allowed spread from `iat` (issued-at time) to `exp` (expiry time) for assertions from that issuer. Its range is 1 to 176400 seconds, which is up to 49 hours. Assertions must carry both claims, and a missing `iat` is rejected.

```hcl
output "max_lifetime" {
  value = data.anthropic_federation_issuer.example.max_jwt_lifetime_seconds
}
```